A solo developer runs a podcast show-notes generator written in Python, still pinned to a 0.x release of the Anthropic SDK. She wants to move to 1.x and has been scrolling through commit history to work out what changed.

One file answers the question. The upgrade guide for taking the Anthropic Python SDK from 0.x to 1.x is `MIGRATION.md` in the `anthropics/anthropic-sdk-python` repository on GitHub:

```
https://github.com/anthropics/anthropic-sdk-python/blob/main/MIGRATION.md
```

It is the authoritative change list for upgrading the SDK package across that major version. In it she will find every breaking change with before/after code, the new minimum Python version, and the upgrade command. If another upgrade write-up says something different, the guide in the repository takes precedence.